The organization link for monthly API credits is one-to-one. A Claude Max, Ultra, or Team plan can link only one Claude Console organization, and each Console organization can receive credits from only one plan. The subscriber can't change the linked organization on their own, and a later change means contacting support. For that reason, the organization to link is the one where you plan to build.